**Annotated listing: pricing a Claude API prompt line by line in TypeScript**

The listing below estimates what the input of a translation request to `claude-opus-5-6` will cost, using the Claude API TypeScript SDK (`@anthropic-ai/sdk`). The translation request itself is never sent.

```typescript
import Anthropic from "@anthropic-ai/sdk";

const client = new Anthropic();
const system = "Translate the user's text into Portuguese.";
const messages = [{ role: "user" as const, content: chapterText }];

const countResponse = await client.messages.countTokens({
  model: "claude-opus-5-6",
  messages: messages,
  system: system,
});

const estimatedInputCost = countResponse.input_tokens * 0.000004;
console.log(`Estimated input cost: $${estimatedInputCost.toFixed(4)}`);
```

**`await client.messages.countTokens(...)`** asks how many input tokens the planned request would consume. A token is the unit in which input is measured and billed. The call is asynchronous and is awaited the same way as `client.messages.create`.

**`model`, `messages`, `system`** describe the request being planned. They hold the model ID, the conversation array and the system prompt that the real call will carry, which is why the listing keeps `system` and `messages` in variables that both calls can share.

**`countResponse.input_tokens`** is the field on the returned object that holds the count.

**`0.000004`** converts tokens to dollars. Input to `claude-opus-5-6` is priced at $4 per 1M tokens, and $4 divided by 1,000,000 is $0.000004 for each token. The constant belongs to this model. A chapter that counted 31,250 tokens would come to $0.125.

**`toFixed(4)`** prints four decimal places, so that chapter appears as `Estimated input cost: $0.1250`. The printed figure is an estimate, it is in dollars, and it covers input alone. The translated text that comes back is not part of it.